**Q: I assume Akil — New York City needs a paid subscription, or at least a card on file, before I can hook it up to Claude. Right?**

No. Connecting Akil — New York City, the Claude marketplace listing for NYC public records, is free. Its listing states that no credit card is required and that no paid Akil plan is required either. One condition sits on the other side of the connection: Claude may have its own plan or workspace requirements. The free connection describes what Akil asks of you, so it does not settle what Claude itself might require of your plan or workspace.